**When one request is refused during an MCP Inspector session**

An MCP server may reject a single request in the middle of a session with `401` or `403 insufficient_scope`, and the MCP Inspector keeps the connection open in both cases. If the cause is an expired or revoked token, the Inspector reads the `WWW-Authenticate` challenge, treating `DPoP` and `Bearer` schemes alike, runs the authorization flow again and retries what failed (automatically in the CLI; in the web client, you are asked to repeat the action). This handling is called re-authorization.